**Why a `text` block can be empty in a remote session transcript**

Not all text that Claude's apps add to a user's message reaches a Compliance API transcript. For a remote session (a Cowork session in an Anthropic-managed cloud environment), Anthropic's endpoint `GET /v1/compliance/apps/sessions/remote/{claude_remote_session_id}/messages` withholds some notes that the apps add for the assistant and do not show to the user. The withholding is limited to those notes, since other added text comes back in full. A withheld note still leaves a trace in the response: its `text` block arrives empty and carries this marker:

```
added_as_context: true
```